A customer who asks whether Anthropic makes a BAA available for commercial products like the Anthropic API or Claude for Work will find that the answer is yes. Anthropic lists the BAA together with its HIPAA-ready configuration, in the wording "HIPAA-ready configuration (BAA available)". That entry appears among Anthropic's commercial compliance credentials, next to ISO 27001:2022, ISO/IEC 42001:2023 and SOC 2 Type I & Type II.